**Next steps, meeting prep and follow-up from client context**

Next steps prepared for an advisor's review, plus client context from meetings, documents and tasks, come to Claude from Jump, an AI platform for financial professionals that built its own skills for this. Support for meeting prep and follow-up, based on client meetings, documents and communications, comes from Nevis, a wealth management AI platform. Both connect through Anthropic's Claude for Financial Advisors.